**What does the Pathmode plugin for Claude actually do?**

Pathmode is a plugin listed in the Claude marketplace. Its job is to connect AI agents to a product team's Intent Layer, which is Pathmode's name for the source that agents draw their product specifications and strategy context from. Once connected, an agent gets three things: strategic context, dependency graphs and implementation prompts. The marketplace page for Pathmode puts it this way: "Connect AI agents to your Intent Layer. Get strategic context, dependency graphs, and implementation prompts." The connection itself is made by the Pathmode MCP Server.